Writing a line such as "you have a memory directory" into an agent's prompt is unnecessary in Claude Managed Agents. For every attached memory store (public beta, persistent text documents mounted as a directory), the platform adds the mount's name, path and access level to the system prompt on its own. A developer may still want to say something particular to the session, for instance that the agent should consult the store before starting work. That text goes on top of the store's `name` and `description`, is injected in the same way, and belongs in the optional `instructions` field, limited to 4,096 characters.